**How to add or change a Tax or VAT ID on an existing Claude Team plan**

Signup is not the only opportunity to give a Tax or VAT (value-added tax) ID for a Claude Team plan. An organization that has already signed up can add an ID for the first time, or modify the one it entered earlier, from Billing Settings.

Before starting, consider the timing. A change to billing details on a Team plan takes effect for future billing cycles only. An invoice that was already completed cannot be updated retroactively, so an ID saved today will not be added to past invoices.

The ID is edited through the payment method:

1. Open Billing Settings.
2. Find the payment method and click the "Update" button beside it.
3. Look in the payment update form, where you should see a field for entering or updating the Tax or VAT ID.
4. Type the new ID, or edit the existing one as needed.
5. Save your changes.

These five steps are the same whether the goal is adding a missing ID or changing one that is already there.

It is also worth checking the billing address while reviewing tax details, because on a Team plan the tax jurisdiction follows from the billing address. Instructions for viewing or updating that address are in the Help Center article titled "Understanding your billing address and tax calculation".